# Decision Guide: Where Should an MCP Server's Workflow Guidance Live?

An author of a Model Context Protocol (MCP) server who wants to teach agents how to use its tools has three places to put that guidance. The comparison below draws on the Skills Extension, SEP-2640 (created 2026-04-23). A skill is an Agent Skill, a directory whose `SKILL.md` holds workflow instructions.

| Option | How it reaches the agent | Limitation or benefit |
| - | - | - |
| Server instructions | The `instructions` field of the `server/discover` result | Practically bounded in size |
| Separately distributed skill | Installed apart from the server | Versioned and discovered separately |
| Skill served over MCP | Files exposed by the server as resources | Ships alongside the tools it describes |

**Is the workflow complex?** Server instructions are a poor home for long procedures. The 875-line mcpGraph skill is the proposal's example of content that does not fit that model.

**Do users find your server in a registry?** When the skill is distributed apart from the server, those users get no signal that a companion skill exists, and the two pieces must be installed and versioned independently. Serving the skill from the server addresses this fragmentation.

**Does the guidance involve more than one file?** Beyond `SKILL.md`, a served skill MAY include additional files and subdirectories, for example references, scripts, examples and assets.

**Will hosts need a different loading path?** Apart from the extension's three methods (`skills/list`, `skills/get` and the optional `resources/directory/read`), everything uses protocol surface that already exists. Hosts that already treat MCP resources as a virtual filesystem can consume MCP-served skills identically to skills on the local filesystem.